Conceding weak points before the other side can raise them makes for the strongest demand letter, according to one skill in the claude-for-legal litigation-legal plugin. Its argument is that over-asserting provokes a reply listing each overreach, which moves leverage and costs the sender the following round. The skill making this claim is demand-draft, which drafts demand letters from a completed intake.